**Timeline of one escalation under the customer-escalation skill**

The customer-escalation skill in Anthropic's customer-support plugin has Claude follow seven steps. This timeline traces them from the first input to the follow-up.

**Step 1: Understand the issue.** This step includes a check on whether escalation is warranted at all. The skill holds that an issue belongs in support when it has a documented solution or known workaround, when it is a configuration or setup matter that support can resolve, or when it is a known limitation with a documented alternative. Support also keeps cases where the customer needs guidance or training rather than a fix, or where similar past tickets were resolved at the support level.

**Step 2: Gather context.** The support platform provides related tickets, the communication timeline and earlier troubleshooting. Chat provides internal discussions and similar reports, and the knowledge base provides known issues, workarounds and documentation. If connected, the CRM (customer relationship management system) adds account details, key contacts and previous escalations. A project tracker, also if connected, adds related bug reports or feature requests and engineering status.

**Step 3: Assess business impact.**

**Step 4: Determine the escalation target.**

**Step 5: Structure reproduction steps,** for bugs.

**Step 6: Generate the escalation brief.** Its What's Needed section must make a specific ask, such as "investigate root cause", "prioritize fix", a product decision, or approval of an exception, and give a deadline for resolution or an update.

**Step 7: Offer next steps.** Claude is told to offer to post the brief in a chat channel for the target team, give the customer an interim response, set a follow-up reminder, or draft a customer-facing status update.